Priya leads a four-person backend group and has been working through Claude Code tasks strictly one after another. She wants to know what her options are for getting several things done at the same time before she changes anyone's habits.

Claude Code has five ways to work on several tasks at once: subagents, agent view (a research preview), agent teams (experimental and disabled by default), dynamic workflows, and projects (public beta on Pro, Max, Ultra, Team, and Enterprise).

Two differences help Priya compare them. The first is how involved she stays, which ranges from steering each conversation herself to letting Claude coordinate a group of workers. The second is where the work runs: on her machine or in the cloud. Running several sessions or subagents at once multiplies token usage, so she should also weigh that cost.